The CrowdStrike Falcon Foundry plugin for Claude turns a natural language prompt into a Falcon Foundry app. A user describes what the app should do, and Claude then scaffolds the entire app with the Foundry CLI, the platform's command-line tool. Claude also imports OpenAPI specs for any API integrations and models the schemas for the app's collections.